An organization may be able to reach a member's attached files and generated figures through data exports, and it keeps those files under its own retention policy. The reason is where the files live: in the organization's account. This arrangement applies to Claude Science on Team and Enterprise plans, where Claude writes and runs code in a chat to analyze a member's data.